A language-tutoring app for iOS 27 resends the same long lesson context on every turn. Its developer searches the Swift API for a setting that marks which part should be reused and how long it should be kept, and finds nothing.

The feature in question is prompt caching, and Claude for Foundation Models, the beta Swift package that plugs Claude into Apple's Foundation Models framework, applies it automatically. There is nothing to switch on. A session is created in the ordinary way, here with `auth` holding the app's chosen `AuthMode`:

```swift
let model = ClaudeLanguageModel(name: .sonnet5, auth: auth)
let session = LanguageModelSession(model: model, tools: [])
```

The package exposes no caching controls. The cache TTL (how long an entry lives) and the placement of breakpoints (the markers for what gets cached) are both fixed from the app's point of view and cannot be configured.